**Q: We want an on-call engineer to sign off on paused tool calls by day, while the same Ruby service drives Claude Managed Agents alone at night. How do we wire the answer in?**

A: Answer from inside the stream loop by sending a `user.tool_confirmation` event that points at the paused event's ID:

```ruby
if event.evaluated_permission == :ask
  client.beta.sessions.events.send_(
    session.id,
    events: [{
      type: "user.tool_confirmation",
      tool_use_id: event.id,
      result: approve(event) ? "allow" : "deny"
    }]
  )
end
```

`approve` is a method you write yourself. It can ask a person or apply a rule of your own, so by day it can put the call in front of your engineer. At night, with nobody watching the run, it should return false so the result is `"deny"`. Whatever logic you choose, never let it allow every paused call.